Storage locations for Zoom Video SDK recordings can be managed from code as well as from the portal. A `POST /v2/videosdk/byos/storage` request adds a location, and `GET /v2/videosdk/byos/storage` returns the list. To change or remove a specific location, the caller sends `PATCH /v2/videosdk/byos/storage/{storageId}` or `DELETE /v2/videosdk/byos/storage/{storageId}` respectively. The Zoom plugin for Claude points to these four endpoints under the name Video SDK BYOS Storage APIs, where BYOS stands for Bring Your Own Storage.